Code review can be shared between Claude and people: no pull request goes without a review from Claude, and certain code additionally remains subject to review by hand. A lead who needs to know which code people keep reviewing manually finds that explained in "The AI-native SDLC playbook", Claude Academy's course on using Claude across the software development lifecycle (SDLC).